**Where do the requests go next? Choosing a destination workspace**

Taking a customer off Enterprise Frontier Safeguards (EFS) on Claude Platform begins with sending their requests through a different workspace. There are two destinations, and the user profile ID travels with each request in both cases.

**Destination 1: the workspace for ZDR traffic.** Choose it for a customer moving to zero data retention (ZDR), unless the rules for stopping ZDR apply. For a customer you'll serve with ZDR, rerouting is the entire job. The eligibility mark on their user profile stays, because ZDR depends on the same mark.

**Destination 2: the workspace without EFS.** This is the general route off EFS. Requests sent through it are handled under that workspace's own storage, retention and Anthropic Human Review settings. A bucket or key that belongs to the customer plays no part there, although both remain attached to the customer's linked workspace.

Two checks come before any routing change.

*Could the requests be refused?* Look first at how to serve customers without EFS. Once a customer's approval ends, the workspace without EFS can turn their requests away as well, so a platform that skips this check may move traffic to a workspace that rejects it.

*Does the customer hold their own bucket?* If so, ask them before the move.

For example, a platform preparing to move a bucket-holding customer who won't use ZDR would review the refusal conditions, put the question to the customer, and only then point the requests at the workspace without EFS.